**Decision guide: choosing a Claude model for long documents on Google Cloud**

Suppose a pipeline has to send lengthy reports, or batches of scanned pages, to Claude through Claude Models on Google Cloud (Google managed), the offering that Google operates as part of Google Cloud's Agent Platform. Four questions narrow the choice.

**How many tokens must fit?** The context window, measured in tokens, depends on the model:

| Model on this offering | Context window |
|---|---|
| Claude 4.6 and later models | 1M tokens |
| Claude Mythos Preview | 1M tokens |
| Other Claude models | 200k tokens |

Input that exceeds 200k tokens points to the first two rows.

**How large is the request in bytes?** Agent Platform caps request payloads at 30 MB. Big documents or many images can hit that ceiling before the token limit is reached, so a 1M-token window doesn't guarantee that a request fits.

**How do the files reach the model?** This offering supports neither the Files API nor URL sources for images and documents. A design that depends on either one needs to change, whichever model you pick.

**Is the model offered where you run, and until when?** Both answers come from Google Cloud. Its page "Anthropic Claude models on Agent Platform" shows which Claude models each region offers and gives their retirement dates:

https://docs.cloud.google.com/gemini-enterprise-agent-platform/models/partner-models/claude

Look up your candidate there before building around it. If your region doesn't offer it, pick another model or another location. If two models both fit your input, compare the dates on which they retire.

One more condition applies if the choice lands on Claude Opus 5.6. The project needs data sharing turned on, which gives Anthropic access to your prompts to that model and its responses, or zero data retention approved for it. Without one of the two, requests return a 403 error.